Switching off extra usage for an organization on the Claude platform does not erase the amount on its `organization` spend limit; the stored `amount` remains and takes effect again when extra usage comes back on. The organization API signals the switched-off state by reporting `false` in a read-only boolean on that limit, while limits of any other kind report `true` without exception. That boolean is the `is_enabled` field of the `SpendLimit` object.